**Tool runner availability in the Claude SDKs**

The tool runner is available in beta across the Claude SDKs: TypeScript, Python, Ruby, C#, Go, Java and PHP. A developer defines each tool once, and the runner manages the entire cycle of tool calls and tool results internally. In TypeScript, each tool is a short definition with a Zod schema. The runner is optional. A developer can still write the loop directly, checking for `stop_reason: "tool_use"`, executing the function and sending the result back.